**Q: I want to add automatic context compaction to my Python agent built on Claude. What's step one, picking a token number?**

Look at the shape of your workflow first. SDK-based compaction, configured through the `compaction_control` parameter in the Claude Agent Python SDK, wipes the conversation history and continues from a summary once a token threshold is exceeded. The first step in the November 24, 2025 Claude Cookbook tutorial is to identify natural compaction points, such as after processing each item or after completing each phase. In a support queue, for example, such a point arrives after several tickets are completed. The threshold comes second: the tutorial suggests starting at 5k-10k tokens if per-item boundaries are clear. For Opus 4.6, it recommends server-side compaction, which requires no SDK-level configuration.